**Resized dimensions versus padded dimensions in Claude vision**

Resized dimensions are the size of an image after Claude fits it to the model's limits. Padded dimensions are that size extended on the bottom and right edges to the next multiple of 28 pixels, which Claude does for every image whether or not it was resized. A 924×1307 image pads to 924×1316. The padding is empty, and content occupies only the un-padded region. Normalizing or rescaling must always use the resized dimensions, since dividing by the padded ones scales every coordinate by a small amount.